**A one-line patch that can bring up an empty database**

Upgrading a board-game café's booking agent, a developer sees Docker Compose halt with `required variable CMA_PG_USER is missing a value`. A coworker offers the username from memory and proposes pasting it into `.env`.

In self-hosted Claude Managed Agents, that value is one of several database and volume names that the `keep-names.sh` script records in `.env`. The error signals that those names are absent, so the fix is to run the script again.

Typing them in during an upgrade is dangerous: with only `CMA_PG_USER` set, or with a wrong volume name, the stack starts with an empty database. The single exception is when the script's own error asks for names. Then add them to the old `.env` and rerun the script.